**Q: Buyer picks the red mug, Etsy still shows the blue one. Can Claude's Variations & Personalization for Etsy plugin fix that?**

That mismatch is what the `option-photos` skill addresses. Included in the Variations & Personalization for Etsy plugin, it links listing photos to variations, which are the selectable options such as colour or style. Once the photos are linked, the picture changes when the buyer chooses a colour or style, so choosing red brings up the photo tied to red. The skill is used in two situations: when a seller wants variation photos, and when a seller says the photo does not match the chosen option.